**Q: Could you give me an ordered checklist for tracing Claude calls from Python with OpenTelemetry? I've never configured it before.**

Four steps cover it with the Anthropic Python SDK:

1. Build a `TracerProvider()`.
2. Attach a span processor with `provider.add_span_processor(...)`.
3. Register the provider with `trace.set_tracer_provider(provider)`.
4. Call the API through a plain `Anthropic()` client.

Step 3 has to happen before the first call that you want traced. Here are the steps together, printing each span to the console:

```python
from anthropic import Anthropic
from opentelemetry import trace
from opentelemetry.sdk.trace import TracerProvider
from opentelemetry.sdk.trace.export import ConsoleSpanExporter, SimpleSpanProcessor

provider = TracerProvider()
provider.add_span_processor(SimpleSpanProcessor(ConsoleSpanExporter()))
trace.set_tracer_provider(provider)

client = Anthropic()
message = client.messages.create(
    model="claude-opus-5-6",
    max_tokens=1024,
    messages=[{"role": "user", "content": "Hello, Claude"}],
)
```